A Clutch provider profile, as Clutch's listing in the Claude marketplace describes it, holds five kinds of detail about a company: client reviews, verified ratings, pricing, services offered, and location. The Clutch.co listing says that every profile includes these. The profiles cover business-to-business service providers such as agencies and consultants, which Clutch helps users find, compare, and hire.